Everyday `ant` CLI commands shouldn't carry organization-admin privileges, yet some Claude Platform tasks, such as managing service accounts through the Admin API, require an `org:admin` OAuth token. The way to satisfy both needs at an interactive terminal is to keep the elevated login in a separate CLI profile. Naming that profile `admin`, the command is:

```bash
ant auth login --profile admin --scope "org:admin" --base-url https://api.anthropic.com
```